`auto_receptionist_number` is the resource name in the granular OAuth scopes that govern phone number assignment for Zoom Phone auto receptionists. The scopes reference of the Zoom plugin for Claude (anthropics/knowledge-work-plugins) maps three endpoints to it:

```
Assign phone numbers         phone:write:auto_receptionist_number:admin
Unassign a phone number      phone:delete:auto_receptionist_number:admin
Unassign all phone numbers   phone:delete:auto_receptionist_number:admin
```

Each also has a `:master` variant in place of `:admin`. The two unassign endpoints share the same delete scope.